**Three layers: how a WinForms app reaches the Zoom Video SDK**

The Zoom Video SDK for Windows is native C++, so a C# WinForms application needs a C++/CLI bridge to use it. The UI Integration Guide for Zoom Video SDK Windows, part of the Zoom plugin in the anthropics/knowledge-work-plugins repository, describes the resulting three-layer design.

At the top is the C# WinForms app (`MainForm.cs`), which works with events and `Bitmap^` objects. At the bottom is the native SDK (`videosdk.dll`), which produces callbacks and raw video frames of type `YUVRawDataI420`. Between them sits the C++/CLI wrapper, `ZoomSDKManager`. It uses `gcroot<T^>`, a holder through which native code stores a managed reference, and it converts frames from YUV to RGB.

The wrapper is declared as a managed class:

```cpp
public ref class ZoomSDKManager {
private:
    void* m_pVideoSDK;              // Hide native types
    void* m_pSessionHandler;        // Native callback handler
    
public:
    // Managed events for C# consumption
    event EventHandler<SessionStatusEventArgs^>^ SessionStatusChanged;
    event EventHandler<VideoFrameEventArgs^>^ PreviewVideoReceived;
    event EventHandler<VideoFrameEventArgs^>^ RemoteVideoReceived;
    
    bool Initialize();
    bool JoinSession(String^ name, String^ token, String^ user, String^ pw);
    bool StartVideo();
};
```

Its private part conceals native types behind `void*`: `m_pVideoSDK` refers to the SDK and `m_pSessionHandler` to the native callback handler. Its public part is what C# consumes. One event, `SessionStatusChanged`, carries `SessionStatusEventArgs^`, while `PreviewVideoReceived` and `RemoteVideoReceived` both carry `VideoFrameEventArgs^`. The three methods, `Initialize()`, `JoinSession` and `StartVideo()`, each return a `bool`, and `JoinSession` takes four managed strings: `name`, `token`, `user` and `pw`.